Before his consulting team adds a slide-making plugin to Claude, Wei wants to see which named actions it exposes for building and changing a deck, so that he recognizes them by name.

Brightdeck, also called A.I. Slides by Brightdeck, lists its tools on its Claude marketplace page. A tool here is a named action that the plugin makes available in Claude. Four of them concern creating and updating decks:

```
deck_create_presentation
deck_create_presentation_v2
deck_create_blank_presentation
deck_update_presentation
```

Three more accompany them:

```
deck_answer_questions
deck_approve_plan
deck_get_task_status
```

Wei can note that every name starts with `deck_`, that both `deck_create_presentation` and `deck_create_presentation_v2` appear, and that the blank presentation has a tool of its own. The names of the second group refer to answering questions, approving a plan and getting a task's status.